Tomasz runs IT for a regional engineering consultancy. His team has finished a tool for drafting site reports, and he wants to decide from a script whether it goes to everyone or only to the surveyors.

The organization Plugins API handles this with Set Plugin Installation Setting:

```
POST /v1/organizations/plugins/{plugin_id}/installation_settings/{target}
```

An installation setting says which members a Plugin is for. This endpoint sets one, or changes one that already exists, on an organization-owned Plugin. Each call addresses one of two kinds of target: the whole organization, or a single RBAC Group. For the surveyors, Tomasz points `{target}` at their RBAC Group; for a company-wide rollout, he points it at the organization. Because the same POST both sets and changes, he uses it again later if the decision shifts.